What happens when you ask the Claude API to charge a customer and it can't? It refuses the request and does not bill you in the customer's place. This guarantee applies to Linked billing (beta) requests whose `billing_policy` is `{"type": "billing_policy", "bill_to": "user_profile"}`. To find the reason for a refusal on `/v1/messages`, read the code in `error.details.error_code`.